Priya, a platform engineer, is writing Terraform for a new Claude Managed Agents agent, and a reviewer asks whose identity the agent's runs will act under and where that is declared.

In the `anthropic_beta_agent` resource of the Anthropic Terraform provider, which is in public beta, the answer is the `execution_identity` attribute. It sets the execution principal for runs of the agent and has two optional nested blocks, `aws_role` and `service_account`. The `service_account` block has no attributes of its own, so it is written as an empty object:

```terraform
execution_identity = { service_account = {} }
```

Priya could also leave the attribute out. Omitting `execution_identity`, sending null, or sending `{"type": "service_account"}` all store the default. If her team wants runs to use an IAM role, she fills in `aws_role` with its `role_arn` string.